Retry logic written for cloud sessions does not carry over to sessions on users' machines in the Claude Compliance API. For a cloud (remote) session, `Remote session not found.` can be a passing condition that ends when a `pending` session starts. Sessions on users' machines (local sessions) have no such provisioning stage, so there is no startup to wait for. The 404 without a transient form is `Local session not found.`